**Can two workers redeem the same message-thread token?**

They can't. In the fallback credit beta on Claude Platform, a credit token from a message thread is good for a single redemption. If one worker retries the refused request on another model and redeems the token, a second worker presenting that token afterward is turned away. The response is a 400 `invalid_request_error` with the message `fallback_credit_token: has already been redeemed; retry without it`. A request that still needs to run must leave the token out.